**Q: I want a smart report about the new unified Claude experience. Should I select Chat and Cowork together as the products?**

There's a dedicated option for it. When you reach the step of choosing which products to run the smart report for, choose "Chat and Cowork unified". That selection runs the report against the new unified Claude experience, the Enterprise feature that brings chat and Cowork together in one conversation on web, desktop, and mobile. The same name is used for the experience in admin settings and in the analytics dashboard, because a member's chat and Cowork usage is reported under Chat and Cowork unified once that member has access.